**Q: My new breakout folder is sitting in `02-breakouts/` in the agent-sdk-workshop repo, but it isn't in the list attendees choose from. Did I miss a step?**

Yes, adding it to the breakout index is a manual edit. In Anthropic's agent-sdk-workshop repository, the breakouts (agents built for particular use cases) are listed in a table titled "Pick a breakout" in `02-breakouts/README.md`. Open that file and add a row for yours.

This is a different file from the README inside your own breakout's folder, which describes your scenario, test prompts and edge case. In the process for adding a breakout, the index row comes after you write that README and before you test with `./workshop breakout my-agent`.